**Exercise: report how a Managed Agents turn ended**

*Task.* Write a TypeScript function that consumes a Claude Managed Agents session's event stream, stops at the right moment, and logs the error state after a failure or the final cost after a budget pause.

*Solution.* Here `handle` is your event handler.

```ts
let lastUsage
let reason

for await (const event of stream) {
  handle(event)
  if (event.type === 'session.usage') lastUsage = event
  if (event.type === 'session.status_terminated') break
  if (event.type === 'session.status_idle') {
    if (event.stop_reason.type === 'requires_action') continue
    reason = event.stop_reason.type
    break
  }
}

if (reason === 'retries_exhausted') {
  console.error(await client.beta.sessions.retrieve(session.id))
} else if (reason === 'budget_reached') {
  console.log(lastUsage)
}
```

*Discussion.* The loop has two exits. One is `session.status_terminated`. The other is an idle event with any stop reason except `requires_action`, the value that means the agent needs input from the client.

After `retries_exhausted`, the session has failed terminally, so the code leaves the stream and fetches the session to inspect its error state.

After `budget_reached`, `lastUsage` holds the final cost. That works because the platform emits a `session.usage` event with that cost immediately before the idle event that signals the spend cap. Breaking is the right default here: the paused session resumes only through a budget update, so a client should remain in the loop only if it plans to change or remove the `budget`.

*Extension.* On a self-hosted sandbox, replace the bare `continue` with a check that a tool call is actually pending, because an idle `requires_action` with nothing to answer means the worker failed.